**When shorthand numbers are refused**

A program analyst who administers Claude for Government for a research office is used to typing scientific shorthand. He enters `1e3` for a seat count and it isn't accepted. On the same visit he notices an error under a value that a colleague saved months ago, and he worries that members have lost something.

Both come from release 2026.11.10.1, which made a breaking change to the Admin Console. Settings, seats, and seat tiers were changed to accept only plain numbers, so he types `1000` instead of `1e3`.

That release also made the Admin Console show an error under any number that is out of range, including one saved earlier. An error on a saved number changes nothing for members, so the message under his colleague's value hasn't altered what anyone can do.